Resuming a turn with Resumable Messages (beta) takes two steps: a response returns a resumption token, and a follow-up request sends it back. On Claude Models on Google Cloud (Google managed), one kind of request can do neither. It receives no token, and it can't submit a token that came from an earlier response. This restriction covers any request that runs in a Google Cloud batch prediction job.